Five AI functions make up the Claude-powered customer experience solution described in the Humach case study. Two serve conversations directly: Digital Voice Agent and Live Agent Assistance. The other three work on content and data: Custom Language Models (CLMs), Sentiment Analysis and Content Classification. All five run on Claude in Amazon Bedrock and are integrated into Humach's platform, mAI Pilot.